A live sports-commentary assistant has a handler that collects summary fragments into a buffer, the same way it collects streamed text. In testing, the buffer always receives exactly one piece, and the developer suspects a bug.

That behavior is expected. When threshold compaction (edit `compact_20260112`, beta header `compact-2026-01-12`) runs during a streamed Messages API request, the `compaction` block, which holds the summary of older context, streams differently from text blocks. Three events arrive for it:

1. `content_block_start`
2. a single `content_block_delta` with the complete summary content
3. `content_block_stop`

There is no intermediate streaming of the summary. The handler can treat that one delta as the whole thing, and an interface that wants feedback can show a simple waiting state between the start event and the delta.